**Four terms used in the Claude Enterprise MCP tunnel check**

The compromise response for an MCP tunnel in Claude Enterprise includes a check of each tunnel's certificates and tokens. These terms decide how that check comes out.

**Expected list.** This is the set of certificate authorities (CAs) that ought to be on the tunnel. The engineer who runs the tunnel stack writes it and hands it over. An Owner (Owner or Primary Owner) holds it against **Certificates** on the tunnel's page and goes through each token as well.

**Extra CA.** The command that prints an install's CA fingerprint doesn't always show an old CA that the tunnel's proxy can still use. For that reason, the engineer, helped by the Owner, adds any other CA that a proxy might still serve. The extra-CA cases are a failed or unfinished replacement or a lost CA, an install that ever connected to the tunnel and prints nothing or a fingerprint missing from **Certificates**, and a return to the old CA.

**Unrecorded CA.** This is an extra CA, old or new, whose fingerprint is in nobody's records. It explains one entry under **Certificates**, and only when all three conditions are met: an extra-CA case applies, a running proxy might still serve that CA, and no record of the fingerprint exists.

**Unknown.** A certificate or token earns this label only by failing two tests together. It is used by no cluster or host, and it is recognized by no Owner. A token that an Owner recognizes is not unknown even if nothing uses it, and neither is a certificate that a host uses.